**Q: I assumed an MCP App is display-only: Claude shows it and that's it. Can a button in my app actually do anything?**

That assumption sells it short. An MCP App, meaning interactive UI that your MCP server renders in a Claude conversation, has capabilities that reach outside its own view. Two of them fit button clicks well:

- **Messages:** your app can send Claude a message. For example, a person clicks a button in the app, and that click asks Claude for a plan.
- **Downloads:** your app can save a file to the user's device.

So if you want a "make me a plan" button, use messages, and if you want people to keep a file that the app holds, use downloads.